An online shop owner's developer added a "stop checking" step to an order-watching agent built on the Claude TypeScript Agent SDK. The step reports success, yet the agent's repeating check still runs.

The step is a `ScheduleWakeup` call with `stop: true`, which cancels pending wakeups instead of scheduling one. It doesn't cancel a recurring `/loop` cron, and that recurring job is what keeps firing. Two optional output fields show what the call did:

```typescript
stopped?: boolean;
cancelledWakeups?: number;
```

`stopped` is true when the call used `stop: true`, and it requires Claude Code v2.1.202 or later. `cancelledWakeups` counts the pending wakeups that were cancelled, and it requires Claude Code v2.1.206 or later. A value of 0 means nothing was pending. The developer should log that count, because `stopped: true` alone doesn't show that anything was cancelled.